**I've run Claude on the default setup for a while. If we adopt EFS, does anything change about who handles the cases that safety monitoring flags?**

Yes. Those flagged cases are called Safety Cases, and automated safety monitoring run by Anthropic finds them under both setups. On the default Anthropic managed option, the reviewer is either a small, specialized team at Anthropic or your own team, and Enterprise Data Controls covers that choice. Enterprise Frontier Safeguards (EFS), which is in beta, removes the choice: Anthropic Human Review is always off, so people at your organization review the Safety Cases. This review is one of the two things EFS always includes, alongside the customer-owned bucket that receives your encrypted Sealed Safety Data.